`time_bucket_width` is an optional parameter of the Usage and Cost Analytics API (beta) that accepts `1m`, `1h`, or `1d`. It splits each combination of grouped dimensions into UTC time buckets, and every row's `starting_at` and `ending_at` then hold the bounds of that row's bucket. A bucket containing no usage or cost yields no rows at all. A recent bucket can also lack rows because its data hasn't arrived yet.